Every projection assumption in an initiation report has to be documented in an Assumptions part of 2,000-3,000 words, and Bull, Base and Bear parameters go in a 1,500-2,000 word Scenario Analysis. Other parts are sized in pages: 3-5 for Investment Thesis & Risks, 6-12 for Company Overview, 10-15 for Financial Analysis & Projections and 8-12 for Valuation Analysis. Page 2 is the Table of Contents, and the appendices contain a Data Sources & References page. This outline comes from the initiating-coverage skill's quality checklist in Anthropic's anthropics/financial-services repository.